Before approving a browser tool for her team, an engineering lead wants to understand how it finds the right button on a page and whether it checks its own work.

The Stagehand plugin for Claude Code uses a CLI-based `browse` command under the hood, CLI meaning command-line interface. It follows a structured snapshot workflow with four steps:

1. Open a URL.
2. Capture the accessibility tree, the page's structured outline of its elements, to get element references.
3. Interact with those elements.
4. Verify the results.

That sequence answers both of her questions. Stagehand acts on references taken from the accessibility tree snapshot, and verification is the last step of the workflow. Her developers ask Claude for web tasks in plain language, and the `browse` command runs underneath.